**Q: People keep saying "session" when they talk about the Claude Agent SDK. What is actually in one, and do I have to save it myself?**

A session in the Claude Agent SDK is the conversation history that builds up while your agent works. It holds four kinds of content: the prompt you sent, each tool call the agent made, each result those tools returned, and each response the agent gave. So it is more than a chat log of text going back and forth; the tool activity is recorded too.

Saving it is not your job. The SDK writes the session to disk automatically, and that stored copy is what makes it possible to come back to the same conversation later.